When a collector shows failed EDR (endpoint detection and response) sensor installs from Claude Desktop but never a completed one, a severity filter is one possible cause. A pipeline that retains only records of severity `error` discards the record of a completed install, because that record is sent as `info`. The fix is to select by event name rather than by severity, matching `lam_vm_edr_extension_install_failed` and `lam_vm_edr_extension_install_completed`.